**Turn one looks almost like any other call**

A tutoring app that wants the Claude Messages API to remember its conversation for a short time does not trim its opening call. It sends the full `messages`, its `system` prompt and its `tools` as usual, and it records the `id` that comes back, because the API saves the conversation and Claude's answer under that value on a best-effort basis. What triggers the saving is the beta header `message-threads-2026-08-12` and one added field:

```json
"thread": {"type": "create"}
```

This is the create request of a message thread (beta).